`current_value` is the field in a Compliance API Security posture entry that states a control's present value, such as `"Off"` for Directory sync (SCIM). An accepted risk on that value depends on its wording: if Anthropic rewords the current value, the accepted risk on it is not in effect. This matters when counting results, because the `passed` rating includes every control with an accepted risk in effect.